`cache_control` at the top level of a request asks for prompt caching on each turn of a Claude API message thread (beta). In the Python SDK it is an argument of `client.beta.messages.create`:

```python
cache_control={"type": "ephemeral"}
```

Because it belongs to the fixed fields, the create request and all continue requests must carry an identical value, and a different one returns a 400 `thread_fingerprint_mismatch`. Setting it does not guarantee a cache write. Nothing is cached before the whole conversation, counted with `system` and `tools`, reaches the minimum cacheable length.